**Newbie here. When I use Claude Code in Cursor's built-in terminal, the text sometimes comes out garbled. Is there an easy fix?**

Try running the `/terminal-setup` command inside Claude Code. Version 2.1.157, released on May 29, 2026, changed that command so that it disabled GPU acceleration in the integrated terminals of VS Code, Cursor, and Windsurf. The purpose was to prevent garbled-text rendering, which is the symptom you describe. Check your version first with `claude --version`, since the behavior arrived in 2.1.157. For anyone looking for Windsurf by name: version 2.1.162 (June 3, 2026) renamed it to Devin Desktop in `/terminal-setup`, following the editor's rebrand.